**Q: Some of our developers like Claude Code's auto mode, and I'm going through the HIPAA example settings deciding what to keep. What's the risk with auto mode, and what are my options?**

In Claude Code's auto mode, a classifier reviews each action in place of a person. If an injected instruction leads to an action that the classifier allows, it runs without anyone approving it. The HIPAA settings example README in the anthropics/claude-code repository gives two responses. Keep the `sandbox` block in `settings-hipaa.json` if your developers use auto mode; that block starts the Bash commands Claude runs inside a sandbox and lets only managed settings list the hosts those commands reach. Alternatively, set `disableAutoMode` to `"disable"` to remove auto mode, and in that case keep `strictPluginOnlyCustomization` too.